With `schemars` switched on, the `anthropic` crate can produce a JSON schema from types that you defined in Rust. The schemas are meant for structured outputs on the Claude API. `schemars` is a Cargo feature, which means an optional part of the crate that you enable by name:

```bash
cargo add anthropic --features schemars
```

The crate is the Anthropic Rust SDK. Because it is in beta, a minor release before version 1.0 can break existing code.